**`updated_at` in an RBAC Group summary**

`updated_at` is an RFC 3339 timestamp that the Claude Code Managed Settings API includes in each RBAC Group summary. It tells when the group's settings, or its position in the precedence order, last changed. A group's position changes whenever the number of groups ahead of it changes. The API is a beta that only Claude Enterprise organizations can use.

```json
"updated_at": "2019-12-27T18:11:19.117Z"
```